**I want to pair up the events from creating and deleting a Claude Tag Bundle credential. Which fields join them?**

Each action records two Activity Feed events, and the credential's `id` sits in a different field depending on the event:

| Action | Event | Field with the `id` |
| --- | --- | --- |
| Add | `ccr_agent_proxy_credential_created` | `credential_id` |
| Add | `ccr_agent_proxy_rule_created` | `injected_credential_id` |
| Delete | `ccr_agent_proxy_credential_deleted` | `credential_id` |
| Delete | `ccr_agent_proxy_rule_deleted` | `cascade_trigger_credential_id` |

The last row applies to a credential deleted with the Claude Tag API, so don't count on that field for other deletions. That API is in beta and restricted to Claude Enterprise organizations.